**I keep trying to make version two of our plugin the live one, and each attempt returns a 400 about the scan. Will waiting help?**

If the `error_code` is `scan_failed`, that 400 doesn't describe a scan in progress. The Claude Enterprise Plugins API returns it when the version's content scan blocks it, and a blocked version cannot be served to members.

One way forward is to choose a different version to serve. The Plugins API troubleshooting guide also covers what to do when a scan blocks a version.

Waiting is the fix for a different code. `scan_pending` (409) means the version's `content_scan` still reads `processing`, and that request can be retried once the scan finishes.